Someone reviewing code in a diff review playground gets cues along the way: hovering over a line brings up the tooltip "Click to comment", a saved comment leaves a 💬 badge on its line, and copying triggers a toast that says "Copied to clipboard!". Going back to change an earlier comment is allowed too. Those four items form the interactive features list in the playground skill's diff review template, published on GitHub in anthropics/claude-plugins-official.